**Don't user and assistant messages have to alternate? I was going to pack the advisor reminder into the same message as my tool results.**

Consecutive user messages are valid in the Messages API, so the reminder doesn't need to share a message. For the beta advisor tool, the recommended shape for the nudge (the reminder that the executor model should consult the advisor model) is a separate user message after the tool results. In Python, where `results` is your list of `tool_result` blocks and `NUDGE_TEXT` is the reminder string:

```python
messages.append({"role": "user", "content": results})
messages.append({"role": "user", "content": NUDGE_TEXT})
```

Anthropic tested this on Claude Haiku 4.5 and Sonnet executors, and the separate message behaved equivalently to a sibling block inside the same message. It also keeps the reminder clearly apart from tool output.